Having bought Claude Enterprise, the claude.ai chat plan, through AWS Marketplace doesn't give you an organization that can be reused for API access through AWS. A first-party Claude API organization can't be turned into one either. Whatever Anthropic organizations your company runs today remain separate, with no in-place conversion path for any of them. The organization you end up using is a fresh one, linked to your AWS account and provisioned when you sign up for Claude Platform on AWS in the AWS Console.